Kwame is building an MCP server that connects to several outside services, including an issue tracker. When a client calls his ticket tool, the server needs credentials for the tracker, and he cannot decide whether his server is the side that is accessed or the side that requests access.

It is both. In the Model Context Protocol (MCP), external authorization is the optional authorization between an MCP server and a third-party resource server, started through URL mode elicitation, which sends the user to an external URL. According to the 2026-07-28 specification, the MCP server then holds two roles:

- It is an OAuth resource server to the MCP client.
- It is an OAuth client to the third-party resource server.

Kwame's server plays the first role toward the calling client and the second toward the tracker. URL mode, introduced in `2025-11-25`, may change in later revisions.